**Skipping the input token arithmetic**

Sizing `max_tokens` to fit exactly what a large prompt leaves free is unnecessary on Claude 4.5 and later models. A developer can ask the Claude Messages API for as many tokens as possible, and if the context window fills first, generation stops with a valid response that should be treated as truncated. The `stop_reason` in that case is `model_context_window_exceeded`. On earlier models, the same value becomes available through the beta header `model-context-window-exceeded-2025-08-26`.